`issuer_url` on an Anthropic federation issuer identifies who issues the tokens that Workload Identity Federation accepts for the Claude API. With Microsoft Entra ID, it must be identical to the token's `iss` claim. For v2.0 tokens that value is `https://login.microsoftonline.com/<TENANT_ID>/v2.0`, and for v1.0 tokens it is `https://sts.windows.net/<TENANT_ID>/`. Both URLs share one JWKS (the set of signing keys), so discovery mode works with either. These are the relevant fields for a v2.0 issuer:

```json
{
  "issuer_url": "https://login.microsoftonline.com/<TENANT_ID>/v2.0",
  "jwks": { "type": "discovery" }
}
```